Sometimes you want a tool in Claude Managed Agents (beta) to be treated the same way on every call, with no case-by-case judgment by the server. There are two such treatments. Holding every call until you approve it is the permission policy `always_ask`. Running every call with no check at all is the permission policy `always_allow`, which you should give an MCP server only if you trust it. The remaining policy, `auto`, is the one whose result can vary, because the server determines it.